**We replayed our saved Claude conversations through Message Batches as a regression test and saw zero "bound to a different conversation" errors. Can I call our history handling clean?**

That run doesn't prove it if the items left `prefix_mismatch_behavior` unset. Such items never get that 400 error. Thinking blocks that fail the prefix check, because content before them changed after Claude produced them, are dropped or, on some models, can be let through. An item can avoid the error and still have contained invalid blocks.

To make the test able to fail, set `params.thinking.block_binding.prefix_mismatch_behavior` to `"error"` in each item:

```json
{
  "params": {
    "thinking": {
      "type": "adaptive",
      "block_binding": {
        "prefix_mismatch_behavior": "error"
      }
    }
  }
}
```

An item with a failing block then resolves as `errored`. Confirm too that the saved histories contain `thinking` blocks, since adaptive thinking can skip easy prompts.